**When the authorization code flow doesn't fit an MCP deployment**

Some Model Context Protocol (MCP) deployments are poorly served by the standard OAuth 2.0 authorization code flow. A background service with no human present is one example, and a company that controls access through a central identity provider is another. For scenarios like these, MCP offers capabilities beyond its core specification, packaged as the official MCP authorization extensions in the ext-auth repository.